Which changes to examine, how deep to go, how often to check in, what form the answer takes and when to stop are all the user's call in Claude API latency work, which also adapts to the project's existing tests and measurements. What the user's working style cannot alter is a set of protections for the result: proof of wins by eval and measurement, same-run comparison, honest null results, separate approval for spending and committing, freshly fetched facts, and seconds, quality and cost reported jointly. These are the six ground rules of the claude-api skill's `/claude-api latency-optimize`.